# The anatomy of a `BetaClaudeTagSlackChannel`

In the Claude API, a Slack channel that has been set up for Claude Tag is represented by the `BetaClaudeTagSlackChannel` object. The beta endpoint Get Slack Channel (`GET /v1/organizations/claude_tag/slack_channels/{id}`) returns one. The object carries the settings that the channel stores or, if the caller passes `include_inherited=true`, the settings that apply in the channel.

Anthropic's sample 200 response shows the layout. Four top-level fields are plain strings: `id`, `created_at`, `updated_at` and `type`, the last of which equals `"slack_channel"`. The other three, `slack`, `settings` and `sources`, are nested objects.

The smallest nested object is `slack`. It has a `channel_id`, shown as `C0456EFGH`, and a `workspace_id`, shown as `T0123ABCD`. Neither is the top-level `id`, and the endpoint's path takes the identifier that begins with `slch_`.

The `settings` object in the sample looks like this:

```json
"settings": {
  "enabled": true,
  "environment_id": "environment_id",
  "guest_policy": { "type": "allow" },
  "instructions": "instructions",
  "model": "model",
  "reply_mode": { "type": "automatic" }
}
```

Both `guest_policy` and `reply_mode` appear as objects with a `type` key.

The `sources` object mirrors `settings` name for name, with members `enabled`, `environment_id`, `guest_policy`, `instructions`, `model` and `reply_mode`. In the sample, each member describes a settings level as `{"slack_channel_id": "...", "type": "slack_channel"}`. The exception is `instructions`: the setting is a single string, but `sources.instructions` is an array of those source objects.